Binder Gauntlet's gene synthesis check applies to the codon-optimised coding sequence of a designed binder. Under the skill's developability reference in anthropics/life-sciences, Claude reports three features: GC %, with an aim of 40–60 %; the longest homopolymer (a run of one repeated base), flagged at ≥ 8; and direct or inverted repeats of ≥ 12 bp. The stated reason is that gene synthesis vendors' complexity screens reject sequences on these features.